**Model settings that never reached the coding sessions**

Kenji's organization hands out Claude Desktop settings from a central server instead of configuring each laptop. Developers tell him that the model setup he publishes there doesn't seem to carry into their coding work, and he has been drafting separate instructions for them.

The central server is a bootstrap server, which delivers configuration to a third-party (3P) deployment of Claude Desktop. In v1.21459.0 (2026-07-14), model configuration delivered by bootstrap began to be forwarded to Claude Code sessions in third-party deployments. Kenji's first check is the app version on the developers' computers. Once they have that update, the model configuration his bootstrap server delivers is passed on to their Claude Code sessions. The change was made for third-party deployments.